**Worked example: an agency's mid-month check with Windsor.ai for Paid Media**

Suppose an agency manages advertising for several clients and uses the Windsor.ai for Paid Media plugin in Claude. Halfway through the month, an account manager wants to know which clients need attention.

The manager begins with `portfolio-analyst`, a component of the plugin that runs the same Windsor.ai review across many accounts at once. An agency can apply it to every client, and a single business can apply it to every brand, site, location or market. The result is one row per client or brand, with flags.

Budget is the next concern, so the manager runs the `/pacing` command. For every connected account, client or brand, it sets month-to-date ad spend against budget and shows which ones are projected to over-spend or under-spend. In this example, one client is projected to over-spend.

A closer study of that client calls for `paid-media-analyst`. Unlike the portfolio component, it is a paid media analyst for one business or one client in Windsor.ai, meant for multi-step performance work across that business's ad platforms, such as Google Ads, Meta Ads and TikTok Ads.

Finally, the manager runs `/wasted-spend`, which searches all connected ad platforms for ad spend that is not converting. The command fixes what it finds only after the user approves, so the manager's approval comes before any change is made.